**An older write-up told me the Compliance API hands back every member's saved instructions along with their preferences. Should I trust that?**

Don't rely on it. On January 5, 2027, the user preferences endpoint of the Compliance API started to withhold the saved instructions of some members. The change applied to some members rather than all of them, so code that calls this Claude Platform endpoint should not assume that saved instructions are returned for every member. It should also not treat absent instructions as proof that a member never saved any. The user preferences endpoint was in beta when the change was announced.